**Finding which project a document belongs to**

A database designer is laying out a table to catalog documents from Claude projects, and one column must link each document to its project. The Claude Compliance API supplies that link in `DocumentMetadataResponse`, the object for `GET /v1/compliance/apps/projects/documents/{document_id}/metadata`. It has eight fields:

- `id`: the document identifier, a tagged ID
- `claude_project_id`: the project the document belongs to
- `created_at`: the creation timestamp, in date-time format
- `filename`: the document's filename
- `md5`: a lowercase hex MD5 of the content
- `mime_type`: always `"text/plain"`
- `size_bytes`: the content's size in bytes
- `user`: the creator, as an object or null

The designer maps `claude_project_id` to the linking column. The table gets no text from this object, because it returns metadata only.